**Decision guide: is full removal the right procedure for your Claude Enterprise MCP tunnel?**

Removing an MCP tunnel in Claude Enterprise is permanent, so three questions come before any command.

*Do you suspect the tunnel was compromised?* If so, follow the procedure for responding to a compromised MCP tunnel in place of the standard removal.

*Will another cluster or host go on serving the tunnel?* In that case you want the procedure for removing one cluster or host. Full removal includes archiving, which disconnects the tunnel's clusters and hosts.

*Is it a research preview tunnel?* Open its page in claude.ai. Any one of these signs identifies it: a **Beta** badge, a **Beta token**, or the absence of a **Connect tokens** section. Read the guidance titled "Upgrading from research preview" first.

When the first two answers are no and any research preview reading is done, go ahead with full removal. Leaving the tunnel alone is no substitute, because its stack (the software installed on your cluster or host) stays running and its tokens and certificate authority stay there.

The remaining choice is which set of commands fits each install:

| Install | Commands to follow |
| --- | --- |
| Helm | Helm commands, which use `values.yaml` and the name `mcp-tunnel` |
| Docker Compose | Compose commands, run in the install's deployment directory |
| Argo CD | Helm instructions wherever Argo CD has none of its own |
| `kubectl apply`, including Kustomize | Helm instructions wherever the tool has none of its own |

An install that has a different install name takes that name in place of `mcp-tunnel` throughout its steps and commands, unless a step says otherwise.